A bookmark to console.anthropic.com saved under the Anthropic Console name did not break when the product was renamed. Under the plan published on September 16, 2025, that address was to go on serving the console until January 12, 2026, and from then on send visitors automatically to platform.claude.com. The destination is the Claude Console, the name that replaced Anthropic Console on the day of that announcement.